**Should Claude be able to start a virtual machine as another account?**

Marcus, a platform engineer at a game studio, is listing what Claude may do in the studio's Google Cloud project. A teammate suggests letting it launch virtual machines under an existing account so that it can run its own scripts.

That permission should stay off the list. Claude Tag's Google Cloud identity connection lets Claude call Google APIs with a short-lived token, either as the federated identity (the identity admitted by your workload identity pool) or as a dedicated service account. In both forms, don't grant the federated identity or the service account any permission that lets Claude run its own code as a service account, for example on a virtual machine. Such code could obtain a Google credential that works outside Claude.

Marcus checks each role he plans to grant for permissions such as `iam.serviceAccounts.actAs` and `aiplatform.customJobs.create`.